**I'm pretty new to this. I had Claude make me a little widget for my Android tablet, and now it only shows "Couldn't load widget." Is there something I can try?**

There are two things to try: tap the widget, or ask Claude to fix it. You can ask in the chat where you made the widget, or use the Tell Claude what to change box on the widget's page, which you can open from Artifacts in the Claude app. When a widget can't load, you may also see "Fix with Claude." Home screen widgets made by Claude for Android are in beta on the Pro, Max and Ultra plans.